Assembly algorithms, applications like RNA-seq, ChIP-seq and ATAC-seq, and unexpected uses such as studying protein folding via sequencing are presented as innovations that grew out of a constraint. The constraint was Illumina's next-generation sequencing approach of many short reads, which initially seemed inferior to long reads and was not what researchers would have "asked for." This account forms Phase 4 of the Parameter Fixation Strategy, a reference in the scientific-problem-selection skill of Anthropic's Bio-Research plugin.